The Canva connector for Claude has three export tools among the 17 on its Claude marketplace listing:

- export-design
- get-export-formats
- get-design-export-status

Their names point to exporting a design, retrieving export formats and checking an export's status. Export is also one of the four actions in the connector's one-line summary, "Search, create, autofill, and export Canva designs".